# Five mistaken beliefs about Claude prompt caching

Prompt caching on the Claude API stores a request prefix up to a breakpoint, which is set with the `cache_control` parameter. Each belief below leads to a wrong design or a misread bill.

**"Every breakpoint carries a fee."** Breakpoints are free, and adding more of them leaves the bill unchanged. Their job is to decide which sections can be cached independently. Charges come from three things: cache writes (25 percent above the base input token price for the 5-minute lifetime), cache reads (cheaper than base input, at a model-dependent rate) and ordinary input tokens for uncached content.

**"A successful response means the prompt was cached."** A prompt shorter than the model's minimum cacheable length runs normally, uncached, with no error, even when it is marked. Zero in both `cache_creation_input_tokens` and `cache_read_input_tokens` shows that nothing was cached, and a short prompt is the likely reason.

**"A longer-lived entry needs a different cache type."** The one supported type is `ephemeral`. An entry lasts 5 minutes unless the 1-hour duration is set.

**"Thinking blocks never reach the cache."** It is true that `cache_control` cannot cache a thinking block directly. Thinking blocks in previous assistant turns can still be cached together with the content around them, and they count as input tokens when read back.

**"Citations can be marked like any other block."** A citation is a sub-content block, meaning that it sits inside a top-level block, and sub-content blocks cannot be cached on their own. The top-level block is the unit to cache. For citations, that means the document content blocks that the citations point to.